A code reviewer sees this comment in a Model Context Protocol (MCP) client: "only soft-deprecated, safe to build on." The author believes the label is a milder warning than ordinary deprecation.

SEP-2596, the MCP feature lifecycle policy created on 2026-04-17, eliminates that distinction. It retires the term "soft-deprecated" and reclassifies existing uses of it in the specification as Deprecated. A feature is in exactly one of three states (Active, Deprecated or Removed), and no softer fourth state exists.

The reviewer should therefore apply the Deprecated expectations. The feature remains in the specification but is scheduled for removal, new implementations SHOULD NOT adopt it, and existing implementations SHOULD migrate before the earliest removal date. She can ask the author to correct the comment and look up the migration path. Because SEP-2596 is a historical record, the current MCP specification and its changelog give the authoritative requirements.